`.data` on a Claude Admin API list result in the Ruby SDK contains one page only, while `.auto_paging_each` on the same result pages automatically through the list. For an Anthropic organization's members, the result comes from `client.beta.organization.users.list(limit: 10)`. The Admin API is the organization-management part of Claude Platform, and Ruby SDK releases from August 26, 2026 on provide it under `client.beta.organization`.

```ruby
page = client.beta.organization.users.list(limit: 10)
page.data # a single page
```